One shared Claude client serves the whole back end of an esports site, which writes match recaps in C#. A new feature needs different HTTP headers, and its author worries that changing them would also affect the recap code.

`WithOptions` in the Anthropic C# SDK avoids that. It accepts a lambda shaped like `options => options with { ExtraHeaders = ... }` and hands back a copy of the client. The client it was called on keeps its settings, so recaps continue as before. On the copy, `Messages.Create` works in the ordinary way.

```csharp
using System.Collections.Generic;
using Anthropic;
using Anthropic.Models.Messages;

AnthropicClient client = new();

var featureClient = client.WithOptions(options => options with
{
    ExtraHeaders = new Dictionary<string, string> { ["anthropic-workspace-id"] = "wrkspc_other" },
});

var message = await featureClient.Messages.Create(new MessageCreateParams
{
    Model = "claude-opus-5-6",
    MaxTokens = 1024,
    Messages = [new UserMessageParam { Content = "Write a teaser for tonight's final." }],
});
```